An API test suite review produces a list of suspected bugs from parallel Claude workers, and an engineer has been rechecking each claim by hand before filing tickets.

Claude's Python orchestration-mode example adds adversarial verification, a second wave of agents that tries to disprove the first. Once the first fan-out wave completes, the same subagent path (a nested loop with bash and a custom `report_findings` tool) runs again over each result. The verifier prompt begins, "Adversarially verify the subagent result below: try to REFUTE it." It tells the verifier to re-derive the claims from the underlying material with bash, to default to refuted if uncertain, and to report a summary of `refuted: <why>` or `confirmed: <why>` citing the file:line or command output that decided it.

The orchestrator, meaning the main agent that requested the fan-out, receives both the original result and its verdict and can weigh them together.